**Q: I'm hooking up our OAuth server to Claude Tag and the connect dialog rejects my Issuer URL with something about the same host. What does it want from me?**

On Claude Tag's **Federated agent access** page, the message "The issuer URL must be an https URL on the same host as the token endpoint. Leave it empty to use the token endpoint as the audience." appears when the **Issuer URL** you entered isn't an HTTPS URL on the host of your token endpoint. With a token endpoint of `https://auth.example.com/oauth2/token`, the value has to use HTTPS and sit on `auth.example.com`.

There are two ways out. Enter the issuer identifier that your authorization server uses on that host, or clear the **Issuer URL** field, in which case the token endpoint serves as the audience.